In a university chemistry lab, an agent looks up reagent properties while its file and shell work happens on a lab server. The administrator reads the outbound proxy logs, finds no trace of those lookups, and wonders why the proxy's rules never block a site. The explanation is where the tools execute. In Claude Managed Agents, `web_search` and `web_fetch` run on Anthropic's servers in every environment type, including self-hosted ones. A self-hosted environment therefore sets no limit on the hosts they reach, and `unrestricted` networking sets none either. Among environment settings, only `limited` networking restricts them, through its `allowed_hosts` list.

For the lab's self-hosted setup, the control that works is a per-tool filter: `allowed_domains` or `blocked_domains`, one of the two per entry, on the `web_search` and `web_fetch` entries in the `configs` array of `agent_toolset_20260401`.